# Questions and answers: hooks, the status line and settings files in Claude Code

**When did Claude Code get a hook for the end of a session?**
The SessionEnd hook was introduced in version 1.0.85 on August 19, 2025. It followed the SessionStart hook, which 1.0.62 had added on July 28, 2025.

**Could a SessionEnd hook show a message from the start?**
Support for `systemMessage` in SessionEnd hooks came later, in 1.0.112 (September 12, 2025). `systemMessage` is a field of hook JSON output for displaying warnings and context.

**Which command set up the status line?**
The command was `/statusline`, added in 1.0.71 (August 7, 2025) so that users could bring their terminal prompt into Claude Code.

**What information was later added to the status line's input?**
Session cost info was included from 1.0.85, the release that also brought SessionEnd. The `exceeds_200k_tokens` value followed three days later in 1.0.88 (August 22, 2025).

**Did editing a settings file call for a restart?**
Version 1.0.90 (August 25, 2025) removed that step by making settings file changes apply immediately.

**What caught mistakes in settings?**
Two checks did. From 1.0.82 (August 16, 2025), validation kept invalid fields out of `.claude/settings.json` files. From 1.0.97 (August 29, 2025), `/doctor` examined permission rule syntax and proposed corrections. A user on a version between those two had the field validation without the `/doctor` rule check.